`client.getAllUser()` returns every participant in a Zoom Video SDK for Web session, and `client.getCurrentUserInfo().userId` gives the app its own user ID. The Zoom plugin's navigation guide for that SDK combines the two after a mid-session join: it loops over the users and attaches video only where the camera is on (`bVideoOn`) and the user is someone else. Here `client` is the `VideoClient` and `stream` is the media stream obtained after joining.

```javascript
const users = client.getAllUser();
const currentUserId = client.getCurrentUserInfo().userId;

for (const user of users) {
  if (user.bVideoOn && user.userId !== currentUserId) {
    const element = await stream.attachVideo(user.userId, VideoQuality.Video_360P);
    container.appendChild(element);
  }
}
```